**`access_type` for organizations limited to billing customers**

`access_type` on a user profile, the record that represents a customer, decides whether some organizations can bill that profile through Linked billing (beta, Claude Platform OAuth). The rule applies to an organization that Anthropic has limited to billing customers, meaning it must bill every model request to a linked profile. It can bill only profiles whose `access_type` is `passthrough`. The Claude API answers requests that bill an `application` profile with `linked_billing_required`.